Planning how an AI host connects over MCP through an authorized workspace connection means settling which host configuration is supported, how the grant flow runs and how a read-only test is carried out. Automations.app covers this planning work in its Claude marketplace plugin, MCP Connections - Automations.app, with the skill named `mcp-agent-connection-plan`.